A travel planner on Claude Sonnet 5.6 searches the web and returns itineraries as JSON. Occasionally a response is unusable, and the developer wonders whether to try again or give up.

The planner uses structured outputs on the Claude API, and the unusable responses carry `stop_reason: "schema_enforcement_failed"`. On Claude Opus 5.6 and Claude Sonnet 5.6, that value means the output never matched the JSON schema. After discarding the response, sending the request again can succeed. If the request was on a message thread, resend it as a new thread. Server tools, such as the planner's web search, can run again on the second attempt.

A second failure calls for a look at the request. Check that the prompt and the schema ask for the same keys and values, for example that both name the same itinerary fields.